**Existing Claude Managed Agents session, $25 cap. Need to change it. Which call, and can it go down as well as up?**

Send a new `budget` to `POST /v1/sessions/$SESSION_ID`. The budget is the session's hard spend cap, with its amount in cents as an integer string. This request moves it to $40.00:

```bash
curl -X POST https://api.anthropic.com/v1/sessions/$SESSION_ID \
  -H "Content-Type: application/json" \
  -H "x-api-key: $ANTHROPIC_API_KEY" \
  -H "anthropic-version: 2026-10-21" \
  -H "anthropic-beta: managed-agents-2026-04-01" \
  -d '{ "budget": { "type": "limit", "max_list_cost": { "amount": "4000", "currency": "USD" } } }'
```

Either direction is allowed. The condition is that the new cap must exceed the list cost the session has already consumed. If the session has used $10.00 so far, for instance, the new amount has to be above `"1000"`.